**Q: What is the CLA.md file in anthropics/claude-code-playground?**

It is an Individual Contributor License Agreement, version 2.2. A contributor license agreement, or CLA, sets the terms under which people license their contributions to a project's owner. This one covers the claude-code-playground project, which the agreement says is owned and managed by Anthropic, PBC, called the "Company" throughout. The repository is a playground of Claude Code setups, skills and demos maintained by the Anthropic DevRel team. Its README states that it is not an official Anthropic product and is not accepting outside contributions yet.